Priya, a backend developer, leaves a long refactor running without a terminal attached. When she opens it after lunch, the screen stays blank for a few seconds and then Claude Code gives up, saying the session isn't responding.

Her refactor is a Claude Code background session, hosted under the background service. The service accepted her request to open it, but no output arrived for about ten seconds. At that point Claude Code decides that the process relaying the session's terminal can't deliver output, and it ends the attempt so that she isn't left waiting. In agent view, the list of background sessions, the footer reads:

```text
Press enter again to restart this session — it isn't responding (its conversation is saved and resumes).
```

From the shell, `claude attach <id>` reports the same cause and exits. The conversation is still saved.